**I ran `beta:sessions retrieve` before cleaning up a leftover volume in self-hosted Claude Managed Agents, and it printed the session. Carry on with `kubectl delete`?**

Stop there, because a printed session isn't deleted. The check, run with the port forwarded and `ANTHROPIC_API_KEY` set, is:

```bash
ant --base-url http://127.0.0.1:8400 beta:sessions retrieve --session-id <session-id>
```

Only `404 Not Found` with `Session not found` clears you to continue. In that case, delete the Kubernetes object that owns the volume:

```bash
kubectl -n cma delete sandboxes -l anthropic.com/session-id=<session-id>
```

That form is for GKE, and other clusters use `sandboxclaims` instead. The session's files go with the object unless the storage class's reclaim policy is `Retain`. To free the volume of a session that still exists, archive it after its turn ends.